**Looking through connector requests (Anthropic TypeScript SDK, beta)**

An organization's connector requests can be read together or one at a time. GET /v1/organizations/connector_requests gives a `BetaConnectorRequestsPageCursor`. For a single `BetaConnectorRequest`, the key is the directory connector ID, placed in GET /v1/organizations/connector_requests/{directory_connector_id}. The Anthropic TypeScript SDK offers the first as `list` and the second as `retrieve` on its beta resource `client.beta.organization.connectorRequests`.

```ts
const requests = await client.beta.organization.connectorRequests.list({ ...params });
const request = await client.beta.organization.connectorRequests.retrieve(
  directoryConnectorID,
  { ...params },
);
```